Last month Dana, a wedding photographer, added a gallery service's connector in Claude and picked **Continue with Claude** to create her account. Today she opens the service's login page and realizes that she never chose a password. Typing her email address into the password form gets her nowhere.

Dana's situation is the reason for a rule in the beta feature that lets developers of remote, Verified connectors add Claude as a sign-in option. People who signed up with Claude have no password with the connector's product. They need a Claude button to sign in when they come back, so that button is required on the login page of the connector's authorization server, next to the other options. Dana should look there for the button with the Claude logo, worded for example "Sign in with Claude", and use it instead of the password form.